**How do I tell whether I need Resumable Messages?**

*New to the Claude API here. What kinds of problems is this resumption feature meant to solve?*

Resumable Messages is a beta feature that spreads one assistant turn over several requests by means of a resumption token. Three situations call for it:

1. The turn needs more output than a single request allows, such as a 20,000-word guide that reaches `max_tokens`.
2. The turn needs more time than a single request allows.
3. Your long responses break off partway through a sentence or a tool call.

In each case Claude can continue its existing work in a later request. The feature targets long responses, so a short one might not receive a token.